# Decision guide: trying or installing a mod from claude-code-playground

The `claude-code/mods/` folder of the GitHub repository `anthropics/claude-code-playground` holds three Claude Code mods, named `blast-radius`, `replay-theater` and `token-weather`. A mod is a plugin with a hooks module. There are two ways to run one.

## Read about the mod first

These mods are personal setups shared as-is, and the repository does not present them as recommendations. Each mod occupies its own folder, which is a complete plugin, and the README inside follows `_template/README.md` and describes how the mod was built. For how to review a plugin before installing it, the repository points to the Claude Code plugins documentation.

## If one mod for one session is enough

Clone the repository, enter the mods folder, and pass the mod's directory to `--plugin-dir`:

```bash
git clone https://github.com/anthropics/claude-code-playground.git
cd claude-code-playground/claude-code/mods
claude --plugin-dir ./token-weather
```

## If the goal is to install mods

Register the mods folder as a local marketplace by running the first command below from inside it. Then install the mods that are wanted, using the marketplace name `claude-code-playground-mods`:

```bash
claude plugin marketplace add ./
claude plugin install token-weather@claude-code-playground-mods --scope user
```

## The two routes side by side

| Goal | Key command |
| --- | --- |
| Try one mod for a single session | `claude --plugin-dir` with the mod's folder |
| Install chosen mods | `claude plugin marketplace add ./`, then `claude plugin install` |